**I run wet-lab experiments and have honestly never used an AI tool for anything. Would the Claude Academy science course be over my head? I assumed these things were aimed at bioinformatics people.**

It isn't limited to computational researchers. AI Fluency for Scientists (beta) is written for working scientists in the life sciences, and that explicitly covers bench, computational and clinical work. No AI experience is needed to start. The lessons are short, 2 to 7 minutes each, so you can fit one between tasks at the bench. Expect to practice as you go, because most of the lessons are hands-on exercises that you carry out in Claude.